Fragmented data and doubtful scientists both help explain why life sciences companies that want AI often do not feel ready for it. The data is split across discovery, development, and regulatory functions, and scientists are right to ask whether AI can meet the rigor of their work. Anthropic names these two causes of the readiness gap in its Enterprise AI Transformation Guide for Life Sciences.